A journalist covering education technology wants to know whether students really use quizzes generated from their own notes, or whether the feature is a novelty that few open.

Anthropic's customer story about Notability gives usage figures for Notability Learn, the app's study layer built on Claude. In the past year, as of that story, students answered 220 million of Learn's quiz questions, about 600,000 a day, and every question came directly from a student's own notes. Over the same period, students viewed Smart Notes summaries, which Claude builds from audio recordings, more than 1 million times.

There is also a monthly figure: in April 2026 alone, roughly 273,000 students answered a study question. The story describes Learn as an experiment that has become a core part of how students use the app.